**Create, confirm, create again: tasks that outgrow one tool exchange**

A calendar agent built on `claude-opus-5-6` might create an event, read the confirmation that comes back, and then create a second event. A program written for exactly one tool call would stop after the first step and leave the job unfinished. Claude API programs solve this by repeating the cycle of running the requested tool and feeding its result back, for as long as `stop_reason` on the latest response reads `"tool_use"`. That repeating `while` construct is called the agentic loop.